**How to Run a Complex Financial Analysis with Claude: Plan First, Then Step Through**

Valuations, financial models and multi-company comparisons depend heavily on methodology choices. For work of this kind, have Claude outline its approach before it calculates anything. You catch problems before time goes into the numbers, and you confirm that Claude's intended approach matches your expectations.

**1. Ask for a plan, not a result.** Avoid "Do a complete valuation analysis of Netflix," which hands Claude too many decisions. Write this instead, where DCF stands for discounted cash flow:

> Create a plan for valuing Netflix (NFLX) using DCF methodology. List the data you'll need, calculations you'll perform, and assumptions you'll make. Let me review before you proceed.

**2. Review what comes back.** Look at the data sources Claude intends to use, test whether the key assumptions are reasonable, note any missing components and adjust the approach. This review often surfaces issues that would be costly to repair once the analysis is finished.

**3. Execute in discrete steps.** Treat each step as a checkpoint where you verify data, check calculations and change methodology if needed. Checkpoints are particularly valuable when several data sources are involved or when one calculation feeds the next.

**4. Make Claude pause between steps.** A prompt such as "Compare these 5 companies and tell me which is best" produces a black-box answer whose data and logic you cannot verify. A stepwise version, using the price-to-earnings (P/E) ratio as the first metric, reads:

> Let's analyze these companies step by step. First, pull their P/E ratios. Show me the results before proceeding to the next metric.